**Why a file saved by Claude Code ends in .bin or .txt**

An extra `.bin` or `.txt` on a file fetched from a connected app was put there by Claude Code, which does this for certain types, `.html` among them. Renaming the file makes it possible to open. Saving has other bounds too: 10 files at once, 500 MB per file, and a five-minute download window for most files. These rules come with file transfers with connectors, Claude's beta feature for sending and saving files.